**Decision guide: what does a request let `/claude-api latency-optimize` do?**

The claude-api skill's `/claude-api latency-optimize` workflow cuts the time per completed task in Claude API applications. What it may touch depends on how the request is worded. Text typed after the subcommand counts as the request, and so does a plain-language latency request made without it.

| The user says | The workflow may |
|---|---|
| "Make it faster", "find what you can", or an idea to try | Edit the working tree without asking again, leaving edits uncommitted |
| The bare subcommand | Describe the diff and offer it |
| A question, or a request for links | Describe any diff and offer it |
| "Change nothing" | Describe the diff and offer it |

**Can it commit or switch branches?** It must ask first. Permission to edit does not include either action.

**Can it spend money?** Every billed run needs a yes. When the user names a budget, all runs that fit within it are approved, and any run that would go past it is not.

**What about a handover to a sibling workflow?** Saying yes to a sibling such as `cost-optimize` merely starts it. That workflow's sign-offs and billed runs still require approvals of their own.

**What if the user is away?** The application's files stay exactly as they were. Each change is built and timed in a copy of the project, placed in a temporary directory that the session can already write to. A new branch is not used for this. Every change returns as a patch file, and that includes the code written to take the timings.